Each step of Tomás's catalog-cleanup agent sends more input tokens than the step before, because every request resends all earlier tool results. He wants evidence that shrinking the history would lower the size of a request.

SDK-based context compaction addresses this growth. In the Anthropic Python SDK (0.74.1 or later), the beta tool runner swaps the history for a summary once usage passes `context_token_threshold`, which defaults to 100,000. The Claude Cookbook tutorial of November 24, 2025 set it to 5,000. Input measured 4,934 tokens on turn 16 and 1,774 tokens on turn 17, just after the first compaction. Tomás can log the same figure:

```python
runner = client.beta.messages.tool_runner(
    model=MODEL, max_tokens=4096, tools=tools, messages=messages,
    compaction_control={"enabled": True, "context_token_threshold": 5000},
)
for message in runner:
    print(message.usage.input_tokens)
```

If his agent runs on Opus 4.6, server-side compaction is the recommended choice and needs no SDK-level configuration.